**Troubleshooting: confusing traffic routing with data storage on the Claude Developer Platform**

**Symptom.** A developer has selected a traffic routing location on the Claude Developer Platform and writes in the team wiki, "Our routing selection determines where Anthropic stores and handles our data." A teammate asks whether that is accurate.

**Cause.** The wiki sentence merges three things that Anthropic describes separately for commercial products such as the Anthropic API and Claude Enterprise.

- *Routing* is about where customer traffic is sent. Claude Developer Platform users do have the ability to select this location.
- *Storage* is about where data is kept. Anthropic states that data is stored in the US. Traffic may go to select countries in Europe, Asia and Australia as well as the US, yet the stated storage location is the US.
- *Internal processing* covers activities such as incident response, product support and safety-related review. Anthropic may process data for these purposes in countries where it or its affiliates operate.

**Fix.** Replace the sentence with wording that keeps the three apart:

> We selected our traffic routing location on the Claude Developer Platform. Anthropic stores data in the US. Anthropic may also process data for internal processes, such as safety-related review, product support or incident response, in countries where it or its affiliates operate.

**Keeping the entry current.** Anthropic's Trust Center News Feed delivers proactive updates about where Anthropic or its Subprocessors operate. The Subprocessor list is where Anthropic documents the cloud service providers that it uses to process customer data. Have the owner of the wiki page subscribe to the feed.